To add a memory to a memory store or list what the store holds, Go code passes the store's ID, and the request is POST or GET on /v1/memory_stores/{memory_store_id}/memories. To fetch, change or delete one memory, it passes that memory's ID with a params struct. The Anthropic Go SDK implements the first group as `New` and `List`, and the second as `Get`, `Update` and `Delete`, all on the beta sub-service `client.Beta.MemoryStores.Memories`.

```go
// newParams is an anthropic.BetaMemoryStoreMemoryNewParams
memory, err := client.Beta.MemoryStores.Memories.New(ctx, memoryStoreID, newParams)

// updateParams is an anthropic.BetaMemoryStoreMemoryUpdateParams
updated, err := client.Beta.MemoryStores.Memories.Update(ctx, memoryID, updateParams)
```